**`clear_tool_uses_20250919`**

`clear_tool_uses_20250919` identifies tool-result clearing on the Claude API, the context editing feature that replaces old `tool_result` blocks with a short placeholder. Its beta header is `context-management-2025-06-27`. Clearing is triggered server-side when a token threshold is reached. The dates in the two strings differ: the identifier ends in `20250919`, whereas the header ends in `2025-06-27`.